Zero data retention (ZDR) is a reason to pause before you link an AWS account, Google Cloud project, or Azure subscription to your Anthropic organization for Claude. Contact your Anthropic account team first if the account already has ZDR, if it has a data retention exemption, or if you offer ZDR to end customers. The setup for a linked cloud account opens with a step to check for reasons to wait.